**Choosing between a connector and a domain entry in Claude Tag**

Whether a host needs a key decides how a Claude Tag admin allows it. If the service requires a credential, the admin adds a connector, and matching requests carry that credential. If a federated connection already covers the host, adding the hostname separately is a mistake, since Claude's requests can then go out with no token. For a host called without any key, a public API being the typical case, the right setting is a domain entry.